**Our Claude Sonnet 5 extractor forces a tool call every time. A teammate says Claude Opus 5.6 won't allow it. True?**

Your teammate is right. Forced tool calls aren't available on Claude Opus 5.6. The `tool_choice` type has to be `auto`, which is the default, or `none`; breaking that rule can return a 400 error. To get the call, ask for it in the prompt.

Moving from Claude Sonnet 5 brings other changes too. Thinking can't be disabled on Claude Opus 5.6, though lowering the effort level reduces it. The default effort is lower than on Claude Sonnet 5. Input and output prices are both higher, so revisit the extractor's budget. The Claude Sonnet 5 migration checklist has the remaining items.